Three items sit on the backlog of a tool that generates unit-test suites with a cheap model guided by a smarter one. The smarter model should be asked less often, it should produce less each time, and its prompt should be reused across a conversation.

Each item matches an optional field of the Claude API's advisor tool (beta, server-side), in which an executor model writes most of the output and consults an advisor model for planning.

- `max_uses` caps advisor consultations per request.
- `max_tokens` bounds the advisor's total output per call, thinking plus text.
- `caching` turns on caching of the advisor's own prompt, which is not cached when the field is omitted.

```json
{
  "type": "advisor_20260301",
  "name": "advisor",
  "model": "claude-opus-5-5",
  "max_uses": 3,
  "max_tokens": 4000,
  "caching": {"type": "ephemeral", "ttl": "5m"}
}
```

All three belong inside the tool definition. The values 3 and 4000 are this team's own choices.